**Limits of the `fqdnGke` egress mode**

The `fqdnGke` egress mode of the `cma-sandboxes` Helm chart restricts Claude Managed Agents (beta) sandboxes to the hosts in `egress.fqdnGke.hosts`, on Google Kubernetes Engine (GKE) with Dataplane V2. It differs from the default mode in having no list of blocked ranges. Any address that a listed hostname resolves to is allowed, so put a host on the list only when you trust its DNS. The mode also leaves a channel open: a sandbox can still carry data out inside DNS lookups.